**After loading the Zoom Apps SDK script, I figured the tidy move is `let zoomSdk = window.zoomSdk`. Harmless, surely?**

No, that declaration breaks the script. The Hello World Zoom App quick start, in the partner-built Zoom plugin for Claude (anthropics/knowledge-work-plugins), flags as critical that declaring `let zoomSdk` causes a SyntaxError. Its `public/index.html` loads the Zoom Apps SDK from `https://appssdk.zoom.us/sdk.js` and assigns `window.zoomSdk` to a variable with a different name, `sdk`:

```html
<script src="https://appssdk.zoom.us/sdk.js"></script>
<script>
  // CRITICAL: Do NOT use "let zoomSdk" - causes SyntaxError
  let sdk = window.zoomSdk;
</script>
```

The rest of the example's frontend makes its SDK calls through that `sdk` variable, including `sdk.config()`, `sdk.getMeetingContext()`, `sdk.getUserContext()` and `sdk.shareApp()`.